**Decision guide: what to do with each Managed Agents stream event in Go**

The event stream of a Claude Managed Agents session (beta, Anthropic Go SDK) yields values of type `anthropic.BetaManagedAgentsStreamSessionEventsUnion`. Given `current := stream.Current()`, the statement `switch event := current.AsAny().(type)` sorts each value into its concrete type. For every type, the program chooses between continuing and exiting.

| Concrete type in package `anthropic` | What to read | Loop |
|---|---|---|
| `BetaManagedAgentsAgentMessageEvent` | `block.Text` for each block of `event.Content` | Continue |
| `BetaManagedAgentsAgentToolUseEvent` | `event.Name`, the tool in use | Continue |
| `BetaManagedAgentsSessionErrorEvent` | `event.Error.Message` | Continue |
| `BetaManagedAgentsSessionStatusIdleEvent` | `event.StopReason.Type` | Continue on `requires_action`, otherwise exit |
| `BetaManagedAgentsSessionStatusTerminatedEvent` | No field is needed | Exit |

Agent messages and tool use events are output to display. An error event deserves a log line, but streaming continues because the session's work may remain open. Idle events need a look at the stop reason, as `requires_action` marks a session that is waiting on you. Termination is an unconditional signal to stop reading.

Both exits happen inside the switch, where Go's plain `break` would end the switch alone. Labeling the loop lets those cases leave the whole `for` statement:

```go
events:
for stream.Next() {
    current := stream.Current()
    switch current.AsAny().(type) {
    case anthropic.BetaManagedAgentsSessionStatusTerminatedEvent:
        break events
    }
}
```

This fragment shows the terminated case only, and the conditional idle case uses the same `break events`.